**Should each progress update contain the full log up to now, so that Claude has the whole picture?**

No, send only what's new. On the Claude API, a progress update for an async tool call is a late `tool_result`, sent after the call's first result, with `"status": "running"`. Its `content` should say that the work is still running and hold only output that you haven't sent. The job ID is the one thing you repeat.

Suppose an earlier update already reported `FAILED test_login`. The next one leaves that line out:

```json
{
  "type": "tool_result",
  "tool_use_id": "toolu_01",
  "content": "Job 12: 200 of 228 tests done so far. No new failures.",
  "status": "running"
}
```

Here, "so far" is the wording that tells Claude the job isn't over.